Of the two URLs typically returned when a meeting is created through the Zoom REST API, one is often time-limited and tied to the host context. That one is meant for the host rather than for participants, and its name is `start_url`. The description comes from the "Meeting URLs vs Meeting SDK Joining" page in the REST API skill of the partner-built Zoom plugin for Claude.